Sofia's code-review agent hands work to helper agents, called subagents, and she is building a replay screen. She wants each helper's messages indented beneath the step that launched it, and she had planned to guess the grouping from message order.

Guessing isn't needed, because the TypeScript Agent SDK records the link. A `SessionMessage`, the record type that `getSessionMessages()` returns from a past transcript, has a property `parent_tool_use_id` of type `string | null`. For a subagent message, it holds the `tool_use_id` of the `Agent` or `Skill` tool call that started the subagent.

```typescript
import { getSessionMessages } from "@anthropic-ai/claude-agent-sdk";

async function replay(sessionId: string) {
  for (const msg of await getSessionMessages(sessionId)) {
    console.log(msg.parent_tool_use_id ?? "no parent", msg.uuid);
  }
}
```

The value is `null` for main-session messages and also for older sessions, so Sofia can't treat `null` in an older session as proof of a main-session message.